To end a user's link from app code in Sign in with Claude (beta), build a JSON body holding the newest refresh token in `token`, the `client_id`, and client authentication, such as `client_assertion_type` with the assertion in `client_assertion`. A failed call should report just the status code and the `error` value, so the response body stays out of logs. The body is POSTed to the revocation endpoint, shown here in Python with `httpx`:

```python
import os
from pathlib import Path

import httpx

body = {
    "token": os.environ["USER_REFRESH_TOKEN"],
    "client_id": "clid_01ABcDeFgHiJkLmNoPqRsTuV",
    "client_assertion_type": "urn:ietf:params:oauth:client-assertion-type:jwt-bearer",
    "client_assertion": Path(os.environ["CLIENT_ASSERTION_FILE"]).read_text().strip(),
}
response = httpx.post("https://auth.claude.com/v1/oauth/revoke", json=body, timeout=10)

if not response.is_success:
    try:
        error = response.json().get("error")
    except ValueError:
        error = None
    code = error if isinstance(error, str) else ""
    raise RuntimeError(f"Revoke failed: {response.status_code} {code}")
```